HTTP status 409 is what a Managed Agents memory update on Amazon Bedrock returns when the request carried a condition and that condition failed. In that case the update does not apply. Making an update conditional is optional: a POST to `/anthropic/v1/memory_stores/{memory_store_id}/memories/{memory_id}` that sets no condition is applied unconditionally. The condition is expressed as a `BetaManagedAgentsPrecondition` and passed in the `precondition` body parameter of the beta Update a Memory endpoint.